**Decision guide: choosing an executor for the Claude Platform's advisor tool**

Anthropic's advisor strategy pairs Opus as advisor with either Sonnet or Haiku as executor, the model that carries out the task. Anthropic's claim for the pattern is near Opus-level intelligence at costs near Sonnet levels. Its evaluations reported on April 9, 2026, all with Opus 4.6 as advisor, bear on which executor to pick.

**If the agent already runs on Sonnet:** the relevant result is that Sonnet 4.6 with an advisor scored higher on both BrowseComp and Terminal-Bench 2.0 than Sonnet 4.6 alone and cost less per task. Those runs used medium effort with thinking turned off.

**If the agent already runs on Haiku:** the advisor raised Haiku 4.5's BrowseComp score from 19.7% to 41.2%, more than double, over 1,266 problems with one attempt each, thinking off, and web search and web fetch tools. The gain came with added cost relative to Haiku 4.5 alone.

**If the workload is high-volume and cost weighs heavily:** Haiku 4.5 with an advisor cost 85% less per task than Sonnet 4.6 solo, in exchange for a score 29% lower. Anthropic calls this a strong option for high-volume tasks that need a balance of intelligence and cost.

**To check against a real workload:** Anthropic recommends running an existing eval suite three ways, on Sonnet solo, on a Sonnet executor with an Opus advisor, and on Opus solo. Enabling the beta for the advisor configuration takes three steps: sending the header `anthropic-beta: advisor-tool-2026-03-01`, adding the `advisor_20260301` tool to the Messages API request, and adapting the system prompt to the use case.